**Claude Code works but can't reach Claude in Chrome**

When everything in Claude Code functions except the connection to the Claude in Chrome extension, and the organization restricts Claude by IP allowlist, look at the proxy's egress address, meaning the address from which its outbound traffic leaves. Anthropic judges the extension's bridge connections by their arriving address. If the proxy uses an address missing from the organization's allowlist for that traffic, the connection fails. The host whose egress needs checking is `bridge.claudeusercontent.com`.